Merge into existing is an option in Claude Desktop for people who use both kinds of import: the import from Claude for Government Web and the import of a zip file exported from an old computer. Using both is supported, though the zip move depends on your organization allowing it. If the Web import already ran on the new computer, Claude Desktop lists the projects that are in both. Select Merge into existing so that each project appears once.